**Building a feature comparison sheet for Claude Platform. What do I put in the two data handling columns for the feature that sends tool arguments while they're still being written?**

That feature is fine-grained tool streaming: the Messages API passes a tool's input to your client while Claude is generating it, skipping server-side buffering and JSON validation. In the HIPAA column, write "Eligible." In the zero data retention column, write "Eligible" too, but add the qualifier that restrictions apply to Covered Models. Only the zero data retention entry carries that qualifier, so don't copy it into the HIPAA column or drop it from the other one. If your sheet has an endpoint column, both statuses apply to `/v1/messages`.